Two tickets are waiting for the tools developer at a courier-locker company, which added its own encryption key to Claude Enterprise last month. An engineer cannot begin a coding session from the browser, and a support lead gets refused whenever she asks Claude something in a team channel. The developer's plan is to have an owner and an admin enable both products.

Neither ticket will close that way. In an organization that uses customer-managed encryption keys (CMEK), Claude Code on the web is off, and members cannot start new sessions even when an owner turns the product on. Claude in Slack is off too, and Claude declines requests even when an admin turns it on.

The engineer can move to Claude Code on the CLI, whose message content is encrypted with the company's key.